In the Model Context Protocol (MCP) specification, version 2026-07-28, "primitives" is the name for the fundamental building blocks that servers provide. Their job is to add context to language models. Through these primitives, three parties take part in rich interactions: the client, the server, and the language model. The server primitives are Prompts, Resources, and Tools.